Conditional tool selection lets Claude's code pick its next tool from the result of an earlier one. It is a pattern of programmatic tool calling on the Claude API, where your tools are called from code in a code execution container (`code_execution_20260120` or later). The Python below parses the output of `get_file_info` and branches on the size:

```python
path = "/tmp/example.txt"
file_info = json.loads(await get_file_info({"path": path}))
if file_info["size"] < 10000:
    content = await read_full_file({"path": path})
else:
    content = await read_file_summary({"path": path})
print(content)
```

Sizes under 10000 lead to `read_full_file`, and all other sizes lead to `read_file_summary`.